**Which Claude models could government cyber defenders use in AWS GovCloud?**

Finding and fixing hidden vulnerabilities was the use that Anthropic put in the headline of its November 30, 2026 announcement for public sector cyber defenders in the United States. Verified security teams from that sector could do cyber defense work with Claude inside AWS GovCloud (US). Anthropic listed three models for the purpose: Sonnet 5.5, Opus 5.5 and Claude Mythos 5.2.